`model.inference_geo` is a read-only String in the `anthropic_beta_agent` data source, which the Anthropic Terraform provider uses to read a Claude Managed Agents agent. It gives the geographic region for model inference. If the field is unset, requests fall through to the workspace's `default_inference_geo` instead.

```hcl
output "inference_geo" {
  value = data.anthropic_beta_agent.example.model.inference_geo
}
```